**The environment key in the Daytona demo**

The environment key, the credential a host uses to poll a self-hosted environment's work queue, stays on the machine that runs `daytona_webhook.py` in the claude-quickstarts Daytona demo. The reason is that the agent runs arbitrary bash and can read whatever its sandbox holds. Each sandbox is given only the work item's per-session `secret`. The sessions token inside that secret is scoped to the one session, so a leaked token cannot claim another session's work.